**Leading or following in life sciences AI**

An organization will either lead the change that AI brings to life sciences or follow competitors who moved first. That choice, rather than any doubt about whether AI will reshape the field, is the question that Anthropic says life sciences organizations face. The company makes this contention near the end of its Enterprise AI Transformation Guide for Life Sciences.